"The Claude Code guide for startups" is an article by Michael Segner, dated August 20, 2026, and published on claude.com. It set out five operating principles for how fast-growing startups use Claude Code, an agentic coding tool, to ship products. The principles were drawn from interviews with more than a dozen companies about how they build products and scale. The guide said of these startups that "they are shipping like organizations ten times their size."